**Q: We build a developer tool. If I remember correctly, the metrics-review skill suggests weekly deployments as a North Star for that kind of product?**

That's correct. The metrics-review skill in Anthropic's Product Management plugin gives "Weekly deployments using the tool" as its example for a developer tool. A North Star metric, in the skill's terms, is the single metric that best captures the core value a product delivers to users. Examples for four other product types appear alongside it:

- Collaboration tool: weekly active teams with 3+ members contributing
- Marketplace: weekly transactions completed
- SaaS platform: weekly active users completing core workflow
- Content platform: weekly engaged reading/viewing time

All five examples are measured weekly, and the skill presents them as examples by product type.